**Which hook pattern suits occasional or opt-in checks**

Some Claude Code hook logic is not wanted all the time. A debugging hook may be needed only temporarily, a development feature may sit behind a feature flag, a project's validation may be opt-in, and a performance-intensive check may be worth running only when it is needed. For these four cases, the plugin-dev toolkit's hook-development reference points to a hook whose script looks for a flag file and exits straight away if none exists. That reference, in Anthropic's claude-plugins-official repository, calls the approach Temporarily Active Hooks and numbers it Pattern 9.